When a user wants complete control of a video experience and does not want an actual Zoom meeting, the work belongs to a custom-session workflow built on the Zoom Video SDK. Once that routing has happened, the reference material comes from a dedicated skill in the partner-built Zoom plugin, found in Anthropic's knowledge-work-plugins repository on GitHub. That skill is named `build-zoom-video-sdk-app`, and its slash form is `/build-zoom-video-sdk-app`.